**Q: My boss wants a monthly Claude API forecast for a bot we haven't launched. Which inputs matter most, and how do I check my guess afterward?**

Start from two inputs, because monthly cost depends mainly on them: the model you choose and how often your application runs. A bot triggered once an hour and one triggered by every customer message need very different forecasts, even on the same model. Check Claude API pricing for the model you have in mind, then estimate the run count.

After launch, compare the forecast with real spend on the Cost page in the Claude Console, at `platform.claude.com/spending/cost`. The same two inputs govern how far the monthly API credits from a Claude Max, Ultra, or Team plan stretch.